Priya builds a tutoring app for iPhone. Students need to enter a video lesson from inside the app, and tutors need to open that lesson as the person in charge. She wants one reference that covers both sides before she sketches any screens.

The Zoom plugin for Claude, kept in the anthropics/knowledge-work-plugins GitHub repository under `partner-built/zoom-plugin`, has an example for this in its Meeting SDK skill, titled iOS Join/Start Pattern. It lives at `skills/meeting-sdk/ios/examples/join-start-pattern.md` and describes two flows: joining a meeting as an attendee, in four steps, and starting one as a host, in three.

The example also lists guardrails that apply to both flows: keep the SDK secret out of the iOS app bundle, register delegates before initiating meeting transitions, and persist the minimal state needed for background recovery.